SDK middleware from Anthropic can change traffic as well as watch it. A middleware is code that runs around each request and forwards the request to a next handler, which is either the following middleware or the step that sends with the HTTP client. On the way out, it may inspect the request or replace it. On the way back, it may return the response that the next handler produced, or return a replacement for that response.